**Fetching a batch with AWS credentials**

AWS credentials, a region, a workspace ID and a batch ID are the inputs of this SigV4-signed curl request:

```bash
curl https://aws-external-anthropic.$AWS_REGION.api.aws/v1/messages/batches/$MESSAGE_BATCH_ID \
    -H 'anthropic-version: 2026-10-21' \
    --aws-sigv4 "aws:amz:$AWS_REGION:aws-external-anthropic" \
    --user "$AWS_ACCESS_KEY_ID:$AWS_SECRET_ACCESS_KEY" \
    -H "x-amz-security-token: $AWS_SESSION_TOKEN" \
    -H "anthropic-workspace-id: $ANTHROPIC_AWS_WORKSPACE_ID"
```

The region appears twice, in the hostname and in the signing string. The `x-amz-security-token` header carries the session token, while `anthropic-workspace-id` carries the workspace ID. This is the form that the Retrieve a Message Batch call takes on Claude Platform on AWS.